**Decision guide: which question to ask the NumbersGame Ramp plugin**

NumbersGame Ramp, listed on the Claude marketplace, lets an accounting firm query a client's Ramp business from Claude. The right request depends on what the accountant needs to learn.

**If bills are absent from the books,** ask what has not synced and why. The plugin shows each bill that has yet to reach QuickBooks or Xero with the obstacle holding it back: coding is missing, an approval is pending, the vendor is not mapped, or the entity's Bill Pay accounts are not set.

**If the need is a total,** ask where the money went. Spend totals are exact and can be grouped by month, person, merchant, department or GL (general ledger) account. Currencies are never mixed.

**If nothing specific is suspected yet,** ask what looks wrong. The problem sweep covers overdue bills, stuck reimbursements, unapplied vendor credits, missing receipts or memos, unusual amounts, personal spend and possible duplicates. The listing calls the duplicates "possible" ones.

**If a particular record is in question,** ask for the detail. Ten tools cover search and lookup. Four search: `ramp_search_vendors`, `ramp_search_reimbursements`, `ramp_search_transactions` and `ramp_search_bills`. Three have "get" names: `ramp_get_vendor`, `ramp_get_bill` and `ramp_get_bill_approvals`. Three have "list" names: `ramp_list_vendor_credits`, `ramp_list_accounting_fields` and `ramp_list_gl_accounts`.